An Enterprise organization already uses customer-managed encryption keys (CMEK). Its admin, Hana, finished turning on Claude Science in Claude, yet the bioinformatics team reports that they still can't bring over projects from the old desktop app.

One more step is needed. For organizations with CMEK, HIPAA or FERPA compliance enabled, or zero data retention for Claude Code, the Claude Science **Set up** flow doesn't turn on **Allow members to add previous Claude Science app work**. Hana has to go to **Organization settings > Claude Science** and turn it on herself. Members can then choose their projects at claude.ai/move-claude-science.

A similar default applies when an organization's data and compliance configuration isn't supported yet: if the setting is available, it stays off until an admin turns it on. Organizations with HIPAA compliance enabled also face a cutoff, as they can't add work after March 31, 2027.